**How Anthropic's life sciences guide frames AI training**

Anthropic's Enterprise AI Transformation Guide for Life Sciences takes a position on how AI training should be viewed. It recommends against treating training as compliance modules. Organizations should instead see it as an investment in their people's ability "to deliver better science with less administrative drag." The recommendation belongs to the guide's Step 3, "Scale impact," which covers moving from pilots to organization-wide adoption.